The session endpoints of Claude's Compliance API, announced by Anthropic on August 11, 2026, return one transcript for each Claude Cowork session and each Claude Code session. That transcript is consolidated and server-hosted. As a result, the prompts, the responses, and the tool activity from a session come back together in a single session record.